**Has on-demand compaction replaced the threshold kind? I don't want to build on whichever one is being phased out.**

Claude Platform supports the two side by side, and they differ in who picks the moment for the summary. With threshold compaction, you set a token count on your ordinary Messages API requests and the API triggers the summary automatically when input tokens reach it. With on-demand compaction, you decide when the summary is written. Choose by how much control over timing you want: the threshold kind suits an app that would rather let the API watch the token count, and the on-demand kind suits one that wants to choose the moment. Threshold compaction is in beta under the header `compact-2026-01-12`.